Three outcomes await an outbound `curl` that Claude runs in a Claude Tag channel. A match on an allow rule lets it through, a match on a block rule stops it, and no match on any rule or credential defers to the network access setting of the sandbox, called the channel's environment. The fallback doesn't apply to a host named by a rule that allows just some paths or methods, as allow rules do by default; unmatched requests there get refused. These rules are domain entries (Claude Tag API, beta, Claude Enterprise only), and the network layer enforcing them is Agent Proxy.